How bad is a given history edit on Claude Haiku 5.5, where a single change to an earlier turn invalidates every `thinking` block after it? A Claude API preserved-thinking migration answers with three numbers per cause: how many conversations it touches, the turn at which the break first occurs, and how many turns of reasoning it costs. Causes are ordered by that last figure, which is called reasoning lost.